Dana, a junior buyer at a furniture retailer, asks Claude to open the pricing folder that her director keeps in SharePoint. Claude can't reach it, and she wonders whether reconnecting her work account would help.

Reconnecting won't change anything, because the Microsoft 365 connector for Claude uses delegated permissions. Claude acts with the signed-in user's own access and nothing more. Dana reaches only the Microsoft 365 data she already has permission for. She can't bypass SharePoint sharing settings or folder permissions, and she can't open other users' private files or emails. The folder becomes reachable through Claude only if she has access to it in Microsoft 365.

Administrators should know one limit of this model: the connector doesn't evaluate Microsoft Purview data loss prevention (DLP) policies itself. The connector is available on all Claude plans.